A shipping-container lessor prototypes its bulk contract reviewer in Python and ships it in TypeScript. It needs the same agent in both languages, able to read many contracts in parallel.

Claude Managed Agents (beta) provides dynamic workflows, agent-written programs that run many agents in phases, enabled through `multiagent` at creation. In Python (SDK 1.13.0 or later):

```python
agent = client.beta.agents.create(
    name="Contract Reviewer",
    model="claude-opus-5-6",
    system=...,
    tools=[...],
    multiagent={"type": "multiagent_20261001", "workflows": {"type": "enabled"}},
)
```

In TypeScript:

```typescript
const agent = await client.beta.agents.create({
  name, model, system, tools,
  multiagent: { type: "multiagent_20261001", workflows: { type: "enabled" } },
});
```

The `system` prompt should say when to start a run, such as for more than a few contracts. The SDK sets the `managed-agents-2026-04-01` beta header automatically. Sessions need a budget, since each agent in a run uses tokens. Amazon Bedrock takes only the `coordinator` type.